A developer building a crossword-clue generator likes to hold the off switch for every vendor the app depends on. For Claude, the wish is simple: the stored data should be locked with a key that lives in the developer's own cloud account, and turning that key off should cut the vendor's access.

Claude Platform offers this as a customer-managed key (CMEK). The organization keeps the key in a key management service it controls, which can be AWS KMS, Google Cloud KMS, or Azure Key Vault, and Anthropic encrypts the organization's data using that key. The key is attached in the Claude Console to each workspace that uses it.

The off switch is not instant. Within about an hour of the key being disabled, Anthropic can no longer decrypt the data it protects. Access to CMEK comes through Enterprise Frontier Safeguards (in beta) or Enterprise Data Controls.